A finance analyst notices that the dollar amounts developers quote from Claude Code never match the monthly bill. Her company negotiated its own rates, so she has been correcting the numbers in a spreadsheet.

By default Claude Code reports list price, unless a host application that embeds it supplies a pricing table. The `modelPricing` setting makes it report spend at the rates the organization pays, so the figures developers see match the bill. It requires Claude Code v2.1.242 or later and is a managed key, so an administrator has to deploy it.

The organization must supply the rates itself, because Claude Code doesn't read them from the contract or from the Claude Console. For a flat 15% discount, the administrator would put this in `managed-settings.json`:

```json
{
  "modelPricing": {
    "multiplier": 0.85
  }
}
```

Per-model rates go in the key's `overrides` map.